Product pages rarely describe the same spec in the same way. A laptop's RAM may appear as "Memory" on one site and be hidden in a collapsible "Tech Specs" accordion on the next, while battery life might read "up to 15 hours" for one model and "12 hrs mixed use" for another. Digging out those buried values and reconciling the labels and claims so that they can be compared is part of what Claude in Chrome, the browser extension for paid Claude subscribers, does during a product comparison.